**Recognizing a `"federation_issuer"` response**

A JSON body whose `type` is `"federation_issuer"` describes an external OIDC identity provider registered with a Claude API organization. The example of such a body carries `id`, `name` and `issuer_url`; `jwks`, `jwks_polling_disabled_at` and `poll_status`; `check_jti` and `max_jwt_lifetime_seconds`; and three pairs: `created_at` with `created_by_actor_id`, `updated_at` with `updated_by_actor_id`, and `archived_at` with `archived_by_actor_id`. It is the 200 response of Get Federation Issuer, `GET /v1/organizations/federation_issuers/{federation_issuer_id}`, which takes an `org:admin` OAuth access token and refuses Admin API keys.